**Which parts of my practice profile actually shape a policy-starter draft?**

The policy-starter skill in Anthropic's ai-governance-legal plugin draws on six sections of the practice profile, the CLAUDE.md file describing your team:

- `## Company profile`: AI role (Builder, Deployer or Both), regulatory footprint, external commitments and practice setting.
- `## Use case registry`: what's already approved, conditional or a red line.
- `## AI policy commitments`: what a prior or current policy already says.
- `## Vendor AI governance`: what the team already requires from vendors.
- `## Governance team and escalation`: who approves and who escalates.
- `## Who's using this`: the lawyer or non-lawyer role, which governs the header and the "adopt this" framing.